In the four-rung hours ladder of quote-build, a skill in Claude for Manufacturing, three rules govern placement. Closed-job actuals flagged `probable_standard` never outrank rung 3, the hours derived from the confirmed geometry estimate. Library feeds, marked `fusion_default`, are treated as rung 4, the first-principles rung, and carry the label "library defaults, not plant data." Setup hours and run hours are kept separate at every rung.